# On-call runbook: alerts from an EFS eligibility list job

Use this runbook when an automated job that downloads the Enterprise Frontier Safeguards (EFS) eligibility list, or marks customers as eligible, starts failing. It is for platforms that offer EFS to their customers on Claude Platform.

**1. Update the tooling.** Move to the latest client SDK or `ant` CLI before anything else, because the eligibility list and marking samples require the latest version.

**2. Establish how your customers get EFS.** If they apply to Anthropic directly, your platform neither receives the list nor marks customers. A 404 on the newest list version and a 403 on a mark are then the expected responses. Close the alert, since nothing needs fixing.

**3. Otherwise, act on the symptom.**

- *404 on the request for the newest list version, or an empty `data` list:* verify that the credential doesn't come from your internal organization. Then verify two things about your organization: it is approved to offer EFS, and it has accepted the EFS terms. One without the other is not enough for the download. If the error persists or the list is empty, escalate to your Anthropic account team.
- *403 on a request that marks a customer:* escalate to the account team.

**4. Don't look for a manual export.** The Claude Console has no download for the list, so nobody can fetch it there while the job is down. If you can't use the API, request the list and each new version from the account team, who send each as a CSV file with that version's ID.